**Can I show progress while the thinking text is hidden?**

We stream from the beta Claude Messages API with `thinking.display` set to `"omitted"`, so our users have nothing to watch during long reasoning. Is there a signal I can turn into a progress indicator?

**Answer:** Use the `estimated_tokens` field on `thinking_delta` events. It is present whenever the `thinking-token-count-2026-05-13` beta is set on the request. Each number estimates the thinking tokens generated since the previous count in the response, so add the values up across the response's `thinking_delta` events to get your indicator.

Expect nulls. The field is `null` unless thinking text is being withheld, as it is with `"omitted"`, and a count is due. The total is a lossy display hint rather than a billable count, and `usage.output_tokens` remains the authoritative figure.